The Rate limits page of the Claude Console, at `platform.claude.com/spending/rate-limits`, displays an organization's usage tier and its current Claude API limits. The Spend limits page, at `platform.claude.com/spending/spend-limits`, displays the monthly spend cap and lets the organization set a limit of its own. On Claude Platform on AWS and Claude Models on Google Cloud (Anthropic managed), the Rate limits page shows **Custom tier** for every organization, regardless of its real usage tier.